**Requesting plugin usage for one day**

To get an organization's plugin usage for a single day from the Claude API, a caller states that day in UTC using the YYYY-MM-DD format. Days before 2026-01-01 cannot be requested. The example asks the Get Plugin Usage endpoint for January 15, 2026, and the day travels in the optional query parameter named `date`.

```
GET /v1/organizations/analytics/plugins?date=2026-01-15
```